`check-options` is the review skill in Variations & Personalization for Etsy, a Claude marketplace plugin. It looks over an Etsy listing's variations (choices such as size or colour) and its personalization (fields that buyers fill in) for mistakes. Examples of what it checks for are sold-out options, odd prices, confusing names and unclear instructions. The skill is used when a seller asks to review options.